**Is there anything in the Claude plugin marketplace for people who sell on Etsy?**

Yes. The Claude plugin marketplace on claude.com lists a plugin called MakeBox for Etsy, which is made for Etsy sellers. Its listing names four areas of work: Etsy SEO (search engine optimization, meaning work on how items turn up in search), creating listings, keyword research, and managing the shop. Using it takes a one-time sign-in to MakeBox after installation, and the seller's Etsy shop is linked inside MakeBox, never through the plugin.